Code that plans to modify the system prompt, the tool list or a fixed parameter after a Claude tool runner (beta) has sent them needs a decision at creation time: build the runner without a thread. Otherwise, where threads are available, the runner defaults to a message thread, and those edits aren't permitted on one. Removing the thread addresses only this restriction. On models with preserved thinking, editing the system prompt or tools can still cause a separate failure.